Adding something to Memory quickly in Claude Code, Anthropic's terminal coding tool, became possible by typing '#' as the first character of a message. Users who wanted to read a long tool result in full could press ctrl+r to see the complete output. For MCP, the tool gained support for the SSE transport. All three additions shipped together in version 0.2.54.